Before Claude researches or drafts anything for a hire at a small business, it first collects all the details about the role that the later work will need. That collection step is called role intake, and it is Phase 1 of the job-post-builder skill. The skill ships in the Small Business plugin by Anthropic, whose files are in the anthropics/knowledge-work-plugins repository on GitHub.